**`bashEditDiffEnabled`**

`bashEditDiffEnabled`, set to true in managed settings, gets every file diff for Bash commands on the Claude Code self-hosted runner. It became relevant with Claude Code 2.1.330, released November 20, 2026, which changed those Bash commands to skip the file diff when nothing needs it. Without the setting, transcripts can lack the diff.

```json
{
  "bashEditDiffEnabled": true
}
```